Two namespaces in the same cluster can map to different service accounts for Claude API access while sharing one registered identity provider, because a single issuer may have many rules. Each workload therefore has to know which rule applies to it. Anthropic will not hunt for a rule that fits the JWT; it checks only the criteria of the rule whose ID the client sent in the exchange request. Workload Identity Federation evaluates federation rules by ID in this way.